Can a beta header be dropped once the tool that needed it is gone? In a Claude API conversation that defined the tool in a message, it cannot. The message holding the definition, dated `type` included, is still part of the history on each later request, so the header continues to go out for the rest of the conversation. This holds when a newer definition replaced the tool and when it was withdrawn by reference through a `tool_removal` block in an appended `role: "system"` message, under the `inline-tools-2026-09-15` beta.